**Q: Our support reps live in claude.ai all day, and they keep asking whether Claude could pull answers from the product docs server we run in-house. It speaks MCP, if that matters. Who do I even talk to?**

Talk to your Anthropic account team and ask for access to MCP tunnels in Claude Enterprise. That version of the feature is meant for your organization's members who work in claude.ai, and it is available in Claude Enterprise.

MCP does matter here: an MCP tunnel gives Claude a path to a Model Context Protocol (MCP) server inside your private network, such as your docs server. The research preview on Claude Platform is a separate route, intended for apps and agents built with the Messages API or Claude Managed Agents.